Unified Claude, the Claude Enterprise experience that combines chat and Cowork, can carry out a whole task. When a request needs code or files, Claude does the work and returns a finished document, analysis or deck for the user to review. A finance user, for example, could ask it to analyze a spreadsheet, flag the three biggest variances from last quarter, and put the findings in a short memo. A quick question still gets a quick answer.